Security analyst Omar keeps two to-do items for the Claude rollout: one feed showing what administrators and members did, and another showing what was said in conversations. He assumes he must build two separate pipelines.

One can carry both. In Claude Enterprise, audit logs are the record of admin and member actions, covering who did what and when. They can be pulled through the Compliance API alongside the conversation record, because the Compliance API includes audit log events as well as chat data and file content. The Primary Owner enables it, and it is generally available on Enterprise plans, excluding Public Sector organizations.

Omar should still keep the two kinds of data distinct. Audit logs are metadata-only, with no prompts and no completions, so when someone asks what Claude produced in a conversation, audit events alone are the wrong answer.